**Do you have to watch while Claude browses?**

Watching is optional. After handing Claude a web task, you can turn to other work, give further direction from your phone or the web, or observe each step in the panel next to the chat, which is also where links chosen in the conversation load. That panel belongs to the built-in browser in Claude Desktop, and the app must be running and online for the browsing to continue.